Dealers' photos arrive at a car-auction site through a feed the developer can't alter, and boxes around dents land in the wrong place. The most reliable remedy is to shrink each image before upload so Claude's pixel coordinates match it, but the feed rules that out here.

The fallback is to correct coordinates after the Claude API responds. Claude reports pixel positions in the image it processed, which is the upload after any server-side resizing. Start from the photo's width and height and the limits of the called model's resolution tier (1568 px edge and 1568 tokens for standard, 2576 and 4784 for high-resolution), and compute the resized size. Divide each returned x and y by it to get fractions from 0 to 1, then multiply by the original dimensions. The method needs the upload's pixel dimensions, so it does not apply to PDF uploads.